**When the top settings are worth using**

A logistics software vendor runs an agent on Claude Fable 5.2 that untangles hundreds of stored procedures and rewrites them as application code over many hours. Most jobs go well with default settings, but the most tangled modules fall short. A manager suggests turning everything up as far as it goes.

The effort parameter has two levels above the API default of `high`, and they serve different ends. `xhigh` is meant for the hardest long-running coding and agentic work, once you have measured a gain. `max` is for finding the model's ceiling and for the rare task where time and tokens don't matter.

The vendor should rerun the difficult modules at `xhigh`, compare the results with `high`, and adopt `xhigh` for those modules if the numbers improve. A trial at `max` shows the most Claude Fable 5.2 can do, while routine modules stay at `high`.